Having tests run before a commit lands is a matter of saying so in the request to Claude, unless the pull request's author lacks write access, in which case local test runs can't be requested this way. Fork pull requests are a separate case: they need `allow_fork_prs: "true"`, and the Security documentation offers a different route to their test results. These rules apply to the Claude Code GitHub Action, hosted at anthropics/claude-code-action.